Each month a school-newsletter service gathers teachers' write-ups and has Claude Haiku 5.5 merge them. One prompt calls them `<text1>` and `<text2>`, another uses `<stuff>`, and a third lists them side by side with nothing to show that they form a group.

Two best practices for XML-structured prompts on the Claude API tidy this up. The first is to use consistent, descriptive tag names across prompts, so that the same kind of content carries the same meaningful label everywhere. The second is to nest tags when the content has a natural hierarchy: a collection goes in a `<documents>` wrapper, and each member goes in its own `<document index="n">` element, where `n` is its number.

```xml
<documents>
  <document index="1">{{YEAR_3_WRITEUP}}</document>
  <document index="2">{{YEAR_4_WRITEUP}}</document>
</documents>

Merge these write-ups into one newsletter.
```